What students must know and be able to do in a social studies lesson is set by the state standard, while the design of the inquiry can come from elsewhere. So if a teacher mentions the C3 Framework by name, Claude is to structure the lesson's tasks with C3's inquiry arc and still let the state standard fix the content. That division, which treats C3 as a guide to inquiry design rather than a set of standards, appears in the social studies reference of the `k12-lesson-differentiation` skill in anthropics/k12-teacher-skills.